Slow answers and lost connections look identical in the logs of a Ruby newsletter tool that asks Claude for subject lines. The maintainer wants timeouts logged on their own.

The Claude API Ruby SDK provides broad classes in `Anthropic::Errors`. `APITimeoutError` catches a client timeout, when the SDK stopped waiting. `APIConnectionError` catches every connection failure, including a client timeout and a mid-stream drop, so the timeout class goes first. `APIStatusError` catches every error response and an error event in a stream. `APIError` catches all of them.

```ruby
begin
  # Claude API call
rescue Anthropic::Errors::APITimeoutError
  # timed out
rescue Anthropic::Errors::APIConnectionError
  # other connection failure
rescue Anthropic::Errors::APIStatusError => e
  # billing issue if e.status == 402
end
```

A status with no class, such as 402, is found by comparing `status`. The error's `error_code` and `type` are symbols, not strings.